**Q: How long do I wait for "Draining" to clear on an EFS bucket? It hasn't budged.**

**A:** Waiting won't clear it. In Enterprise Frontier Safeguards (EFS, beta), a customer-owned bucket shows as **Draining** under **Storage destinations** in the Claude Console once you've taken it off every workspace, and the status doesn't end by itself. To end it when retiring the bucket, delete the storage destination, which is the bucket's entry in that list. As long as the status is **Draining**, keep the bucket and Anthropic's access to it. Remove that access only after the delete finishes or your Anthropic account team tells you to. Claude Platform on AWS is the exception: a storage destination that a workspace has used can't be deleted there, so the bucket stays **Draining**.